Before approving a new add-on for his team, Gareth, the operations lead at a digital agency, wants a complete inventory of the actions it makes available inside Claude. The add-on in question is the extension for Lindo AI, a website builder platform for agencies.

Its listing in the Claude marketplace names ten tools:

```
create_website
create_page
create_blog
publish_blog
list_websites
create_client
list_clients
assign_website
generate_magic_link
allocate_credits
```

The list gives Gareth the inventory he asked for, and it matches what the listing says the extension does: create websites, pages and blog posts using AI directly from Claude, and manage clients, assign websites, generate magic login links and allocate credits within the conversation. The first five tools concern sites and their content, while the last five concern clients, site assignment, login links and credits.